# Flashcards: exceptions to remember about Managed Agents deployments

These cards drill the easily forgotten rules of scheduled deployments in Claude Managed Agents, a beta feature that runs an agent on a cron schedule and creates one session per firing. `initial_events` is the list of events that kicks off each run.

**Card 1.** *Which event type may appear in a deployment's `initial_events` but not in a session's?*
`system.message`.

**Card 2.** *Does a lone `system.message` satisfy the starting-event rule?*
No. The list must also hold a `user.message` or a `user.define_outcome`.

**Card 3.** *An agent closes stale tickets in a helpdesk system every night. What opens the run?*
`user.message`. Filing, escalating and closing tickets all change records in outside systems, and such work leaves the grader no artifact to score, so `user.define_outcome` is the wrong choice.

**Card 4.** *Can a deployment on a self-hosted environment use a memory store?*
Yes, it can attach `memory_store` resources, and an SDK worker is required.

**Card 5.** *Where is that memory store attached?*
Through the API or SDK. The Console deployment form does not offer memory stores when the environment is self-hosted.

**Card 6.** *Which beta header gates the feature?*
`managed-agents-2026-04-01`.

**Card 7.** *Who sends that header?*
The SDK does so automatically for calls under `client.beta.deployments.*` and `client.beta.deployment_runs.*`. A curl request has to include the line itself:

```bash
-H "anthropic-beta: managed-agents-2026-04-01"
```